Oskar sells climbing gear and tracks his stock in a system other than Shopify, Square or NetSuite. He assumes he is shut out of using it for reorder planning. The inventory-planner skill in Anthropic's small-business plugin describes its named connectors as "the tested paths, not a wall."

When an owner wants the flow to use a tool that isn't connected or listed, the skill tells Claude to offer the `build-connector` skill. That skill checks the connector directory first and connects through Zapier otherwise. It never hand-builds against a raw API.

Once the connection exists, Oskar's tool joins inventory-planner like any other optional connector, under the same approval gates. Purchase orders and vendor emails would still wait for his explicit yes before being sent, just as they would with one of the listed systems.